**`CLAUDE_CODE_DISABLE_1M_CONTEXT`**

`CLAUDE_CODE_DISABLE_1M_CONTEXT=1` keeps Claude Code sessions at a 200K context window. Set it in your shell or in a settings file. It has two effects: the `[1m]` model variants are removed from the model picker, and models that run with the 1 million token window by default, such as Fable models and Haiku 5.5, are treated as having a 200K window.

```bash
export CLAUDE_CODE_DISABLE_1M_CONTEXT=1
```